Trying to restrict a warehouse-planning assistant to hand-picked helpers, a developer changes one setting and the create call comes back with a 400. The agent runs on Claude Managed Agents (beta, header `managed-agents-2026-04-01`), and the cause lies in its `multiagent` configuration.

Enabled `workflows` and enabled `subagents` each take two optional settings. `predefined_agents` lists agents by reference, and `inline_agents` is either `{"type": "enabled"}`, the default, or `{"type": "disabled"}`. Disabling `inline_agents` while `predefined_agents` is empty returns a 400. The developer had disabled it without listing anyone. Adding at least one entry avoids that combination:

```json
"multiagent": {
  "type": "multiagent_20261001",
  "subagents": {
    "type": "enabled",
    "predefined_agents": ["agent_abc123"],
    "inline_agents": { "type": "disabled" }
  }
}
```

The alternative is to omit `inline_agents`, which leaves it enabled. The same rule applies under `workflows`.